An IT administrator at a sporting goods chain, Tomás, receives a ticket from the e-commerce team. They want Claude connected to Bloomreach, and they ask him to issue whatever credentials are necessary. He starts by looking for the place to generate a key.

No such key has to be made. The connection is Loomi Connect, the plugin in the Claude marketplace that lets Claude work with Bloomreach Marketing and Search accounts, and it calls for no separate API keys for Claude. Each user signs in through Bloomreach SSO, which is Bloomreach's single sign-on.

One prerequisite does need Tomás's attention: the plugin requires a Bloomreach account with Loomi Connect enabled. His reply to the ticket therefore has two parts. First, confirm that Loomi Connect is enabled on the company's Bloomreach account. Second, have the team members sign in via Bloomreach SSO rather than wait for an API key.